**I'd like to tweak the cloud setup that Anthropic's Verification Portal gave me to match our conventions, then finish the link from my other laptop. Any problem with that?**

Both parts cause trouble. Run the setup in the cloud account you entered, exactly as the Verification Portal shows it, because verification checks for exactly that setup. This holds for an AWS account, a Google Cloud project, and an Azure subscription alike.

Once the setup finishes, click **I've granted access**. The portal saves your attempt from that point on, but only in the browser where you clicked it, so return to that same browser to continue.